**Reading and writing memory tools for Bedrock agents**

Changing a memory store in the Claude Managed Agents beta on Amazon Bedrock takes one of four writing tools: `memory_append`, `memory_delete`, `memory_str_replace` or `memory_write`. These need a store attached to the session as `read_write`. Looking at a store without changing it is the job of `memory_search`, `memory_list` and `memory_read`. Together the seven make up the toolset whose `type` is `memory_toolset_20261030`.